**Q: I pass a custom prompt to Claude Code with `--system-prompt`. Can part of it get the global prompt caching that the SDK's array form gets?**

Yes, starting with Claude Code 2.1.275, provided the prompt contains a boundary line with this exact marker:

```
__SYSTEM_PROMPT_DYNAMIC_BOUNDARY__
```

When a `--system-prompt` includes that line, the text above it is cached globally. The SDK's array form of the system prompt was already cached this way, and version 2.1.275 brought the same treatment to the `--system-prompt` flag. The improvement covers only the portion above the marker, and only prompts that contain it.